**`SKILL.md` and the context window**

The `SKILL.md` file holds the instructions of an Agent Skill. Once the skill activates, the full body of that file loads into the agent's context window. It sits there alongside the conversation history, the system context and any other active skills. As a result, every token in the skill competes for the agent's attention with everything else in that window.